An event-ticketing company has a refund-handling agent on a self-hosted Managed Agents server. The agent was stopped automatically on Monday, an administrator brought it back, and on Tuesday it was stopped again. A developer is considering filing a bug about resumes not sticking.

The behavior comes from risk detection, which can pause agents automatically according to a rule. Resuming an agent doesn't exempt it from that rule. If the agent still meets the rule, the next check can pause it again, and that explains the second stop.

The useful step is to compare the agent with the rule described under Pause agents automatically, because another resume can have the same outcome while the rule is still met. The developer also needs an administrator's help for any further resume: only an administrator can resume an agent that risk detection or an administrator paused.